How far back can an export go? A developer scheduling an archive job for a logistics company's Claude Enterprise organization needs that answer before picking how often the job runs. It depends on where the data comes from.

Local sessions in the Compliance API, the ones that run on users' machines, are held by Anthropic for 6 years by default. If the organization has set a finite custom conversation retention period, that period applies instead. In organizations with HIPAA readiness enabled, the period is 30 days.

Remote sessions, which run in the cloud, are also held by Anthropic, but no default retention period applies to them.

OpenTelemetry logging for Cowork and Claude Code is different: the data sits on your infrastructure and follows your policies.

The job's schedule for local transcripts should fit inside whichever of the three periods applies to the organization.